**Decision guide: is parallelization the right workflow for this task?**

The Claude Cookbook notebook "Basic workflows" (December 19, 2024) offers three Python patterns for combining LLM calls. Prompt chaining breaks a task into sequential subtasks that build on earlier results. Routing selects a specialized path based on characteristics of the input. Parallelization spreads independent subtasks over multiple LLM calls that run concurrently. The questions below separate them.

**Does any subtask need another's result?** If so, chaining is the match. The notebook's chain example extracts numbers from a report, converts them, sorts them and formats a table, and each step consumes the previous output.

**Does the input determine which prompt to use?** That points to routing, which the notebook shows with support tickets sent to a billing, technical, account or product prompt.

**Does one prompt apply to several inputs that stand alone?** Choose parallelization. The notebook demonstrates it with a stakeholder impact analysis, where customers, employees, investors and suppliers are analyzed concurrently and no analysis depends on another.

**How many calls should run at once?** The sample helper exposes this as `n_workers`, with `llm_call` as the notebook's function for one LLM request:

```python
def parallel(prompt: str, inputs: list[str], n_workers: int = 3) -> list[str]:
    with ThreadPoolExecutor(max_workers=n_workers) as executor:
        futures = [executor.submit(llm_call, f"{prompt}\nInput: {x}") for x in inputs]
        return [f.result() for f in futures]
```

The stakeholder example leaves the argument out, which sends its four inputs through a `ThreadPoolExecutor` limited to the default 3 workers. The number of inputs and the number of workers are separate quantities and need not be equal.

**Can the helper ship as it stands?** All three implementations are samples written to convey core concepts, and the notebook states that they are not production code.